**A colleague says every client tool can be async because our application executes it. True for the text editor tool?**

No. On the Claude API, an async call (a `running` result now, the real result later) must go to a custom tool. Anthropic-schema client tools, such as bash, text editor, memory and computer use, don't qualify even though your code runs them.

If slow commands currently pass through one of these, typically bash, give the agent a custom tool for those commands and declare the wait tool beside it:

```json
[
  {
    "name": "build_image",
    "description": "Build the container image of one service. A build takes minutes.",
    "input_schema": {
      "type": "object",
      "properties": { "service": { "type": "string" } },
      "required": ["service"]
    }
  },
  { "type": "wait_20261101", "name": "wait" }
]
```

Calls to `build_image` can then receive `"status": "running"` on a model that supports async tools.